**I assumed that cancelling a Ralph loop kills some background process that the plugin runs. Is that how it works?**

No. The Ralph Loop plugin for Claude Code runs its loop inside your current session, using a Stop hook that blocks Claude's exit and repeats the prompt. Its cancel-ralph command works on a single file, `.claude/ralph-loop.local.md`, and none of its steps terminates a process.

The command takes the presence of that file as the sign that a loop is active. Inside the file, a field named `iteration:` holds the number of the current iteration. To cancel, the command has Claude delete the file:

```bash
rm .claude/ralph-loop.local.md
```

The plugin is published in the anthropics/claude-plugins-official repository on GitHub, under `plugins/ralph-loop`.